An engineering manager receives an audit of his team's context files for Claude Code. One file scored 64 and another scored 41, and he needs to know how serious each number is.

The audit came from the claude-md-improver skill in the CLAUDE.md Management plugin of anthropics/claude-plugins-official. That skill grades CLAUDE.md files, which hold Claude Code's project context, on a 100-point scale with five letter grades:

- **A (90-100)**: comprehensive, current, actionable
- **B (70-89)**: good coverage, minor gaps
- **C (50-69)**: basic info, missing key sections
- **D (30-49)**: sparse or outdated
- **F (0-29)**: missing or severely outdated

A score of 64 is a C, meaning that the file has basic information but lacks key sections. A score of 41 is a D, meaning that the file is sparse or outdated. Either file would need at least 70 points to reach a B.